Claude's memory feature treats health information from the Function integration (the Function Health connector) in a particular way. It is designed so that Claude does not use sensitive health data in future conversations. At the same time, Claude still keeps the user's areas of concern in mind and lets them inform the user's conversations.